Priya runs a small translation service and plans her engineering quarters around when the Claude models she depends on will go away. She has been copying dates into a spreadsheet by hand and wants her code to read them instead.

The List Models endpoint of the Claude API, `GET /v1/models`, carries that date. Every model object in the `data` array has a `retires_at` field, an RFC 3339 datetime string holding the retirement date currently scheduled for that model.

Two conditions matter for her planning. The schedule can be revised up until retirement happens, so a stored date may go stale and her job should fetch it again. The field is also `null` in two cases: while the model's `lifecycle` is `active`, and while no retirement has been scheduled. Her parser has to accept `null` as well as a datetime.